**How a self-hosted Claude Managed Agents server gets its configuration**

Self-hosted Claude Managed Agents is not open by default. An organization asks its Anthropic account team for access. A person whose Claude Console organization already has access signs in to the Claude Console and switches to that organization.

Once deployed, the server draws its configuration from two places. Ordinary settings live in a single YAML file. Credentials stay out of that file entirely: the server picks them up from environment variables, or from the identity that the cloud provider attaches to the host machine.

The location of the YAML depends on the deployment. With Docker Compose, it is `compose.config.yaml`, which sits next to `docker-compose.yml` in the extracted release archive. With Kubernetes, it is the `server.config` value of the server Helm chart, and you change it in your values file.

Each setting has a key in the file, and most have an environment variable too. When a setting has more than one possible value, the order is fixed. The variable wins over the file, and the file wins over the built-in default. If the file sets `server.addr` and `CMA_SERVER__ADDR` is also present in the server's environment, the server listens on the address in the variable.

The startup log shows which layer won. It lists every setting you set and most defaults, with the origin of each value:

```
server.addr=0.0.0.0:8400 (file)
```

This line says that the listening address came from the YAML file. Secrets appear as `***` in place of their values.